`anthropic` is the Python package used to call Claude in Microsoft Foundry, and `@anthropic-ai/foundry-sdk` is the dedicated TypeScript package for the same platform. Each has a companion Azure Identity library that is installed when Microsoft Entra ID authentication is used.

Python:

```bash
pip install -U "anthropic"

# For Entra ID authentication, also install the Azure Identity library
pip install azure-identity
```

TypeScript:

```bash
npm install @anthropic-ai/foundry-sdk

# For Entra ID authentication, also install the Azure Identity library
npm install @azure/identity
```